`stop` works with every non-whitespace stop sequence in Claude's OpenAI SDK compatibility layer. Alongside it, `stream` and `stream_options` are fully supported for streaming, and `max_tokens` and `max_completion_tokens` for output length. The `model` field needs a Claude model name. In Python, with `client` as an OpenAI client pointed at the Claude API:

```python
response = client.chat.completions.create(
    model="claude-opus-5-6",
    messages=[{"role": "user", "content": "List five rivers."}],
    max_tokens=1024,
)
```